AI Fluency for Scientists, a Claude Academy course in beta, is organized into six parts. "Lay the groundwork" produces a plan for collaborating with AI and rules for what data to share. "Give AI the context and goals it needs" follows, and then "Build good habits for working with AI," which teaches seven habits that apply to any AI tool. The remaining parts are "Learn to work agentically," "Find the edge of Claude's evolving capabilities," and "Set benchmarks for the progress that matters to you."